**Signature of the Claude Cookbook `zoom` tool (Python)**

`zoom` is the image-magnifying tool defined in the Claude Cookbook zoom-tool notebook with the Anthropic Python SDK's `@beta_tool` decorator.

```python
@beta_tool
def zoom(x1: int, y1: int, x2: int, y2: int, image_index: int = 0) -> list:
    ...
```

`x1` and `x2` are the left and right edges of the region, and `y1` and `y2` are the top and bottom edges. All four are absolute pixels in the image as Claude sees it, with the origin at the top-left corner. `x2` must be greater than `x1`, and `y2` must be greater than `y1`. `image_index` defaults to 0.